**Briefing: the bid fields and the contract that records them**

*Subject:* how the supplier-quote-request skill in the Claude for Manufacturing plugin structures supplier bids, as set out in its reference file `bid-comparability.md`.

**What suppliers are required to state**

1. Unit price at each quantity
2. Tooling and NRE (non-recurring engineering), priced separately
3. Tooling ownership
4. Lead time
5. Minimum order quantity, which often proves larger than the quantity quoted
6. Currency, explicitly
7. Price validity period
8. Exclusions or assumptions, listed and not left implied; the reference remarks that this is "where the surprises live"

**Detail on two of the items**

Lead time is not a single number. A bare "8 weeks" is what the reference wants to avoid. The bid should give first article and production lead times separately, each running from a named event such as receipt of order or receipt of tooling approval.

Tooling ownership belongs in the bid because the reference weighs it equally with price. Whoever holds the tooling at the end decides whether the plant can bring in a second source later.

**How returned bids are recorded**

Every bid that comes back is read into a shared contract, `shared/contracts/supplier-bid.md`, which mirrors the mandated structure field for field. When a supplier has not supplied a field, that field is entered in `fields_missing`, and the restatement request, which asks the supplier to resubmit in the required shape, names it. A bid that gave no currency, for instance, would have that omission listed and then cited in the request. For the next stage the reference points to `bid-comparison.md`.